So that a typo can be caught, a labor rate or other commercial figure typed during Claude for Manufacturing setup is displayed back one time, within the approval draft's internal rates section. Five places must stay free of it: the gaps list, the config profile page, the setup summary, the post-write confirmation and the request for a yes. A pre-send check looks for typed rate numbers elsewhere in the reply and forces a rewrite on finding one. The `onboarding` skill lists this among its approval gates.